`stop_sequences=["</category>"]` is the argument that the Claude Cookbook guide "Classification with Claude" passes to `client.messages.create` in the Anthropic Python SDK when classifying tickets. The prompt asks Claude to reply in the form `<response><scratchpad>...</scratchpad><category>Label</category>`. After the call, the code joins the response's text blocks into one string, keeps whatever follows the last `<category>` tag, and strips whitespace to get the label.

```python
MODEL = "claude-haiku-5-5"
response = client.messages.create(
    messages=[{"role": "user", "content": prompt}],
    stop_sequences=["</category>"],
    max_tokens=4096,
    model=MODEL,
)
text = "".join(b.text for b in response.content if b.type == "text")
label = text.split("<category>")[-1].strip()
```